**Q: We have branch protection on `main`. That guarantees a Claude Code scheduled run can't push there, right?**

Only if the credentials used for the push can't bypass the rule. Branch protection rules and rulesets on GitHub are the way to control where a Claude Code cloud scheduled task (formerly a routine, in research preview) can push, but which identity GitHub checks depends on how the run pushes:

- **Anthropic-managed infrastructure, or self-hosted runs pushing through Anthropic's git proxy:** GitHub applies the rules to the GitHub access you connected. A rule that this access can bypass doesn't block the push.
- **Self-hosted runs pushing with git credentials your deployment provides:** the push is checked against those credentials instead.

Check the bypass rights of whichever access applies to your runs.